**I'm reading a Claude Tag channel through a Terraform data source and want the settings actually in effect, not just what's saved on the channel. Possible?**

Set `include_inherited = true`. With it, the data source reads the settings that apply after inheritance instead of the stored ones. The argument works on the Anthropic Terraform provider's data sources for one channel (`anthropic_beta_claude_tag_slack_channel`) and one workspace (`anthropic_beta_claude_tag_slack_workspace`).

Those same two data sources also accept `find_one_by`. It helps when all you have is Slack's own IDs: it finds the matching Claude Tag ID, `slch_` for a channel or `slws_` for a workspace. Keep in mind that the Claude Tag API is a beta for Claude Enterprise organizations only.